**swift-lsp (Claude Code plugin)**

swift-lsp is a Claude Code plugin kept in the `/plugins` folder of Anthropic's GitHub repository `anthropics/claude-plugins-official`. That folder holds the internal plugins that Anthropic develops and maintains. The plugin provides SourceKit-LSP, the Swift language server, to Claude Code, and through it Claude Code gets code intelligence for Swift projects. Its README sits at `plugins/swift-lsp/README.md` and links to the SourceKit-LSP project at https://github.com/apple/sourcekit-lsp for more information.